**Checking before I duplicate work: the AnnData that `integrate_cross_system` returns already has a UMAP and Leiden clusters, doesn't it?**

Yes, it does. After training, the `integrate_cross_system` function in the sysVI batch-correction reference of the scvi-tools skill (bio-research plugin, anthropics/knowledge-work-plugins) saves the model's latent representation in `adata.obsm["X_integrated"]`. It then computes neighbors on that embedding, followed by the UMAP and the Leiden clustering, before returning the AnnData and the model.

```python
adata.obsm["X_integrated"] = model.get_latent_representation()

sc.pp.neighbors(adata, use_rep="X_integrated")
sc.tl.umap(adata)
sc.tl.leiden(adata)
```